A computer science student has just cloned anthropics/cwc-workshops and changed into the `agent-battle` folder. Nothing is running yet, and he wants a Minecraft character on a local server that he can send commands to.

The Agent Battle bot server, a mineflayer bot with an HTTP interface, comes up in three steps. First he installs Java 21 on the host and the Node dependencies in the `bot` folder. Next he starts the Minecraft server, which downloads a jar of about 50 MB on its first run. Then he starts the bot itself. The trailing `&` leaves each process running in the background.

```bash
sudo apt-get install -y openjdk-21-jre-headless && cd bot && npm install
./server.sh &
node bot.js &
```

The first line ends inside `bot`, which is where `server.sh` and `bot.js` live, so the other two commands run from there.